**I reused my web search error handler for web fetch, assuming the codes were identical. Now I'm getting values it doesn't recognize. What's the real set?**

Web fetch has its own list of ten codes. In the Claude Messages API, a `web_fetch_tool_result` block may contain a `web_fetch_tool_result_error`, whose `error_code` takes one of the values below.

Four are shared with web search: `invalid_tool_input`, `too_many_requests`, `max_uses_exceeded` and `unavailable`.

Six more are missing from the web search list: `url_too_long`, `url_not_allowed`, `url_not_in_prior_context`, `url_not_accessible`, `unsupported_content_type` and `content_too_large`.

Going the other way, the web search codes `query_too_long` and `request_too_large` are not part of the web fetch set.